Keeping a Zoom App's state identical for all meeting participants can be done in three ways, according to the Zoom plugin for Claude. An app can relay changes through a server using Socket.io, pass messages directly through the Zoom Apps SDK with `connect()` and `postMessage()`, or use a CRDT through the Y.js library. These three options are the state synchronization patterns set out in the plugin's Collaborate mode guide.